# Who holds what during a pushed sign-in with Claude

A pushed authorization request (PAR) keeps the values of a Sign in with Claude request out of the browser. Your back end delivers them straight to `auth.claude.com` and gets back a short-lived reference called a `request_uri`. Signing in with Claude is a Beta Service, so its endpoints, parameters and behavior can change, and it might not be suitable for production use.

| Value | Pushed to `/v1/oauth/par` | Kept in the user's session | In the browser's redirect URL |
|---|---|---|---|
| `state` and `nonce` | Yes | Yes | No |
| Code verifier | No | Yes | No |
| `code_challenge` | Yes | No | No |
| `scope` and `redirect_uri` | Yes | No | No |
| Client assertion | Yes, except for public clients | No | No |
| `client_id` | Yes | No | Yes |
| `request_uri` | No, it is the reply | Yes | Yes |

The code verifier is the secret that the push never contains. Only the challenge derived from it goes out, and the verifier waits in the session for the code exchange. In Python, with authlib:

```python
state = secrets.token_urlsafe(32)
nonce = secrets.token_urlsafe(32)
code_verifier = secrets.token_urlsafe(64)
code_challenge = create_s256_code_challenge(code_verifier)
```

The client assertion is a short-lived JSON Web Token (JWT) issued by your identity provider. It travels in the `client_assertion` field next to `client_assertion_type`. A public client has no assertion and drops both fields.

Once the push succeeds, the back end answers the click with a 302 to `https://auth.claude.com/oauth/authorize?client_id=...&request_uri=...`. The browser carries those two parameters and nothing else. The callback check (Step 2), the code exchange (Step 3) and ID token validation (Step 4) read `state`, the verifier and `nonce` from storage.